**Results from a Claude model aren't good enough: what next?**

Suppose a workload on Claude Sonnet 5.5 produces weak output. The first question is whether someone turned effort down; if they did, restoring it is the fix to try. Otherwise the step is one tier higher, Claude Opus 5.5, at its default effort. The opposite complaint, good output at too high a price, calls for staying on the present model and testing a reduced effort level.